# Questions About Working in the "Claude Dispatch" Project

Users of Dispatch, the retired Claude Cowork beta, who click "Copy to project" in Claude Desktop (Pro, Max, and Ultra plans) end up with a private project called "Claude Dispatch." These answers cover what is in it.

**Does Claude still have my preferences?**
Yes. Preferences, ongoing work, and Claude's notes are copied to the project's memory and to its Library.

**One large note is in the Library but not in memory. Why?**
Any note over 100 KB goes only to the Library.

**Can I resume old conversations?**
The chat history is added to the Library as a file Claude can read, so you can continue from where you left off.

**Why does a long chat lack its beginning?**
Very long chats retain the newest messages. The cap is 20 MiB for a copy and 64 MiB for a download.

**Will the scheduled-tasks file run my tasks?**
No. It states each task's purpose, its timing, and the folders it uses, and nothing more. One-time tasks don't appear in it.

**Can Claude still work on my computer when I message from my phone?**
The new version of projects, which is in beta and rolling out gradually, lets you message Claude from a phone. To give Claude your files, connect a folder on your computer and ask Claude to run a thread there. The computer must be awake and connected.

**Is a project the same as Dispatch?**
No. Projects don't match Dispatch feature for feature.